**`BetaBrowserStateTabEntry`**

`BetaBrowserStateTabEntry` is one open browser tab as reported in the `tabs` inventory of a `browser_state` block in the Claude platform's beta Messages API. Its `tab_id` is the caller-assigned identifier. `title` and `url` describe the page that the tab currently shows, and they may be empty strings, as both are for a blank tab. `active` marks the tab that is active after the call. Whenever `tabs` is non-empty, exactly one entry is marked.